**Q: Attaching my KMS key fails on Claude Platform on AWS. The policy has both `aws:SourceArn` and `aws:SourceAccount`. Should I drop both conditions?**

Drop only `aws:SourceAccount`. Anthropic's calls to your customer-managed encryption key (CMEK) send the source ARN alone, so an `aws:SourceAccount` condition makes attaching fail. Take it out of both service principal statements and leave `aws:SourceArn` in place.

Next, confirm that the policy covers the workspace you're attaching to. A key policy that lists workspaces needs this workspace added to each list. A policy with no such list needs an `aws:SourceArn` condition that matches this workspace's ARN, and a mismatch is no reason to remove that condition.